An engineer at a training company built a script that issues admissions to a Zoom Events workshop, changes them and cancels them. Now a colleague wants the same script to print the full roster of issued admissions, and he wonders whether his existing permission already names that call.

According to the classic OAuth scopes reference in the Zoom plugin for Claude (anthropics/knowledge-work-plugins), it does not list it. The write scopes, `zoom_events_tickets:write` ("Create event tickets") and `zoom_events_tickets:write:admin` ("View and manage event tickets information"), are both associated with Create tickets, Update ticket and Delete a ticket. Get a ticket and List tickets appear under the read scopes, `zoom_events_tickets:read` and `zoom_events_tickets:read:admin`. A scope is the named OAuth permission an app requests, so he adds a read scope for the roster and keeps the write scope for issuing, editing and deleting.